Lucia, a tech lead, wants every file write in her project checked against team conventions that call for judgment and are hard to express as a script.

For complex logic, the create-cowork-plugin component schemas in Anthropic's anthropics/knowledge-work-plugins repository recommend a prompt-based hook. A hook is an action that a plugin attaches to an event in `hooks/hooks.json`, and the prompt-based type states the check as a written instruction:

```json
{
  "type": "prompt",
  "prompt": "Evaluate whether this file write follows project conventions: $TOOL_INPUT",
  "timeout": 30
}
```

Prompt-based hooks are supported for four events: Stop, SubagentStop, UserPromptSubmit and PreToolUse. Lucia attaches hers to `PreToolUse`, which fires before a tool call executes. A prompt-based hook on `PostToolUse` or `SessionStart` would fall outside that supported list.